The Rivet SDK runbook that ships with the Zoom plugin in `anthropics/knowledge-work-plugins` gives two pieces of advice about state in `@zoom/rivet` integrations. For long-lived integrations, it says to persist OAuth tokens and state. For event handlers, it says to keep idempotency, meaning that processing the same event again has no additional effect, so that retries and duplicate events are handled safely.